# Worked example: clearing issues in an ASC 606 model with Claude in Excel

This example follows the Claude Academy tutorial in which an accountant validates a multi-tab revenue recognition workbook built for ASC 606, using Claude in Excel.

**The findings arrive together.** Once Claude had read the workbook, it listed problems without being asked to hunt for them: a reconciliation gap, a duplicate, a missing entry and some flagged items. The accountant saw the full list at once, rather than meeting the problems tab by tab, and picked a starting point:

> Yes, please look at the reconciliation issue first.

**The fix waits for approval.** Claude showed what it had found, laid out the math, and described its recommended fix along with what would change. The workbook stayed untouched at this stage, which gave the accountant room to check the logic. The edit happened only after this reply:

> Yes, go ahead.

**An earlier finding comes back.** The conversation then moved on to a new column and a chart. Later, the accountant returned to the list with a loose reference:

> Let's go back to the issues you identified—a missing journal entry and one other I think?

Claude remembered what it had flagged, so nothing needed to be explained again and the model did not have to be re-read.

**New entries match old ones.** To add September journal entries, Claude analyzed the July and August entries already in the file. It found that revenue was split 80% Platform, 12% Support and 8% Services, and it applied that same logic to September. The percentages came from this workbook's own history, and the added rows followed the established pattern.